**Q: Once Step 3 of Anthropic's clinical-trial-protocol skill is marked complete, the protocol is ready to use in a real study, right?**

No. The example metadata in Step 3 of the clinical-trial-protocol skill, from Anthropic's anthropics/healthcare repository, marks the protocol as a draft for planning purposes. The `notes` array in the example `waypoints/02_protocol_metadata.json` includes these entries:

```json
"DRAFT for planning purposes",
```

```json
"Requires biostatistician review",
"Requires IRB approval",
"Requires FDA feedback",
"Sponsor TBD items require completion"
```

Four things are still outstanding according to those notes: review by a biostatistician, approval by the IRB, feedback from the FDA, and completion of the sponsor's TBD items. Another note directs the user on to Step 4 for assessments, statistics and operations.